`ProjectFile` is the object that describes a binary file attached to a project in the Claude Compliance API's List project attachments response. Its fields are:

- `type`: `"project_file"`
- `id`: the file identifier, for example `claude_file_abcd`
- `created_at`: the creation timestamp in RFC 3339 format
- `filename`: the display name, such as `document.pdf`
- `md5`: a string or null
- `mime_type`: a string
- `size_bytes`: a number or null

It appears in the `data` array of `GET /v1/compliance/apps/projects/{project_id}/attachments`.